**Marking a Claude system prompt for caching by hand**

To put the prompt cache marker on the system prompt itself, a developer needs a content block to attach it to. The prompt text is therefore wrapped in a text block, the block receives a `cache_control` key, and a list containing it is passed as `system`. Here is that manual caching pattern in a full Claude API call with the Python SDK:

```python
response = client.messages.create(
    model="claude-opus-5-6",
    max_tokens=16000,
    system=[{"type": "text",
             "text": "You are an expert on this large document...",
             "cache_control": {"type": "ephemeral"}}],
    messages=[{"role": "user", "content": "Summarize the key points"}]
)
```